`Params` is the object on a batch request that holds its message parameters in the Anthropic C# SDK. Within `BatchCreateParams.Requests`, the list submitted to the Claude Message Batches API, each entry pairs `Params` with a `CustomID` string such as `"req-1"`. The entry below fills `Params` with `Model`, `MaxTokens` and `Messages`, using a `UserMessageParam` for the user's turn.

```csharp
new()
{
    CustomID = "req-1",
    Params = new()
    {
        Model = "claude-opus-5-6",
        MaxTokens = 1024,
        Messages = [new UserMessageParam { Content = "Hello" }],
    },
}
```